`ReviewExpiryDays` accepts a number of days up to 9,999 and defaults to 2,555, about 7 years. In Terraform its name is `review_expiry_days`. It decides when Safety Case files and your team's responses expire in an Amazon S3 bucket used as customer-owned storage for Enterprise Frontier Safeguards (EFS, beta), and it is the one value in the setup file that you can set yourself. A file expires whether or not its review is complete, so check with your Anthropic account team before choosing a low number.